`/review-fi-portfolio`, the fixed income portfolio review command of the LSEG Financial Analytics Plugin in Anthropic's anthropics/financial-services repository, runs through seven steps in order:

1. Gather portfolio holdings.
2. Price all bonds.
3. Enrich with reference data.
4. Project cashflows.
5. Run scenario analysis.
6. Add curve context.
7. Synthesize the report.

Collecting the user's inputs comes first, and the written report comes last.